**Why input tokens rise slightly on a cited Claude request**

A small rise in input tokens is expected when a Claude API request begins asking for source references on its documents. The extra tokens come from system prompt additions and from the chunking of documents, which for plain text and PDF files means splitting them into sentences. Both are part of the citations feature, which a request activates by setting `citations.enabled=true` on its documents. A developer estimating input usage for document question answering should allow for this slight overhead.